**Filling menus from the session instead of hard-coding them**

Raj's dashboard for a TypeScript Agent SDK agent has hand-typed lists of models and slash commands that keep going stale. He also wants to display the account in use and the context usage.

The `Query` object returned by `query()` can report these things:

- `supportedCommands()` resolves to `SlashCommand[]`.
- `supportedModels()` resolves to `ModelInfo[]`.
- `supportedAgents()` resolves to `AgentInfo[]`.
- `accountInfo()` resolves to `AccountInfo`.
- `getContextUsage(opts?)` accepts `detail` as `'summary'` or `'full'`.
- `initializationResult()` returns the full initialization result, including commands, models, account info and output style configuration.
- `reinitialize()` re-sends the `initialize` request and returns a fresh result instead of the cached first-connect one, which suits recovery after a transport gap.

```typescript
// q is the Query object
const models = await q.supportedModels();
const usage = await q.getContextUsage({ detail: "summary" });
```